**Settings → Webhooks in the Console**

Settings → Webhooks is where webhooks for Claude Managed Agents, such as `session.status_idled` and `session.budget_reached`, are registered in the Console. Registration is a one-time step. It issues a signing secret that begins with `whsec_`, which your server uses to verify incoming requests. The secret is shown only once, at creation, and should be stored in your secrets manager.